**Is `catch (AnthropicException)` enough as a catch-all in the C# Claude SDK? I'd like one handler for everything.**

Not quite. `AnthropicException` misses two failures that arrive as .NET's own types. A client timeout, where the SDK stopped waiting, throws `TaskCanceledException` from `System.Threading.Tasks`. A connection that drops mid-stream throws `IOException` from `System.IO`. Both need their own handlers.

`AnthropicException` does cover these narrower classes' errors, all in `Anthropic.Exceptions`:

- `AnthropicApiException`: every error response.
- `AnthropicSseException`: an error event in a stream.
- `AnthropicServiceException`: error responses and stream error events together.
- `AnthropicIOException`: a connection failure before a response arrives.

The two I/O names look alike but mark different moments: `AnthropicIOException` is for failures before any response, and .NET's `IOException` is for drops during streaming.